Twenty attributes describe each product line in a furniture maker's catalog database, and a developer hopes to copy all of them onto the matching Claude projects as labels.

That plan runs into the limits on project tags, which the Claude Admin API manages in beta (header `ce-project-tags-2026-10-09`). A tag is a tag key with a value, and four ceilings apply:

- A project can hold at most 16 tags after a request. Tags whose tag key is archived count toward the 16.
- An organization can have 64 active tag keys.
- One request to set tags can name up to 64 tag keys, and removals are included in that number.
- A tag key's list can have 250,000 active values.

Twenty tag keys fit within the organization's 64, but no single project can carry all twenty. The developer should choose at most 16 per project and remove old tags to make room.